A Claude Tag session that was already underway in Slack might hold on to plugins and instructions after their Bundle, the named set of access that supplied them, is taken away. The session is told that its access has changed, yet those two parts might remain with it. Plan for this when revoking access by detaching a Bundle from a channel or workspace through the Claude Tag API, a beta offered to Claude Enterprise organizations only.